**We run `claude-mythos-5-1` on Google Cloud. Is preserved thinking production-ready there, or preview only?**

Preserved thinking, the feature that determines whether Claude can use thinking blocks you send back from earlier turns, has stable status. `claude-mythos-5-1` is a supported model, and Claude Models on Google Cloud is listed as stable in both its Anthropic managed and Google managed forms. The other supported model IDs are `claude-mythos-5-2`, `claude-fable-5-1`, `claude-fable-5-2`, `claude-opus-5-5`, `claude-opus-5-6`, `claude-sonnet-5-5`, `claude-sonnet-5-6` and `claude-haiku-5-5`. Beyond Google Cloud, the feature is stable on the Claude API, Amazon Bedrock, Amazon Bedrock (bedrock-runtime), Claude Platform on AWS and Microsoft Foundry.